Managed Agents on Claude Platform keeps thinking always on, so an agent cannot be configured to skip it. Thinking is Claude's reasoning before an answer, and the option to turn it off exists only on the Messages API, where `thinking.type` is set to a value that the model accepts. With Managed Agents, the substitute is to lower effort on the agent's model.